Anthropic's variance-analysis skill, part of the finance plugin in the knowledge-work-plugins repository, includes a quality checklist for variance narratives, the written explanations of why an actual figure differs from budget or another baseline. By its standard a good narrative is specific, naming the actual driver rather than saying "higher than expected". It is quantified, with the dollar and percentage impact of each driver, and causal, explaining why the variance happened and not just what happened. It is also forward-looking, actionable and concise, at 2-4 sentences.